A request for access and the configuration work that follows go to the same place when Claude runs on Amazon Bedrock, and that place is AWS. Someone who knows the Claude Console well should still leave it aside for this job and open https://docs.aws.amazon.com/bedrock/latest/userguide/anthropic-efs-enterprise-data-controls.html, the setup guide that AWS maintains. That guide is the route to Enterprise Frontier Safeguards (EFS) on Bedrock, where EFS is currently in beta.